Switching a browser agent from Amazon Bedrock (bedrock-runtime) to Claude Platform on AWS keeps its model on the supported list in all but two cases. Every other model that bedrock-runtime lists for the browser use tool via the Messages API, such as Claude Opus 5.6 or Claude Fable 5.2, is also listed on Claude Platform on AWS. The two that drop off are Claude Mythos 5.1 and Claude Mythos 5.2.